An infrastructure engineer supplies provider credentials to the desktop app through a helper instead of a fixed key. He sees the helper being called repeatedly through the day and wants to know what sets the rhythm and where its result is kept.

Claude Desktop on third-party (3P) holds credential-helper output, the credential that such a helper returns, in memory. It keeps the output for the number of seconds in `inferenceCredentialHelperTtlSec`, then discards it and fetches it again. The repeated calls are therefore expected behavior. The value is in seconds, so if he set `inferenceCredentialHelperTtlSec` to `600`, the app would hold each result for ten minutes before discarding and re-fetching it. A smaller number shortens the time each result stays in memory, and a larger number lengthens it.